An organization rolling out Claude Enterprise may want every team on Claude chat from the first day while only some teams get Claude Code, and some of those only later. Working out that pattern of who gets what, and on what schedule, is the surface-access decision. The products being assigned, including Claude chat, Claude Cowork and Claude Code, are called surfaces. Admins should treat the choice as a matter of judgment, because it can't be computed from a fixed formula.